**A pairing session: from one Claude beta to two**

Mara had this Claude Python SDK call on her screen when Tomas sat down.

```python
client = Anthropic()

response = client.beta.messages.create(
    model="claude-opus-5-6",
    max_tokens=1024,
    messages=[{"role": "user", "content": "Hello, Claude"}],
    betas=["context-management-2025-06-27"],
)
```

"Why does it go through `client.beta`?" Tomas asked.

"That namespace is for calling the Claude API with betas enabled, meaning experimental features that aren't in the standard API yet," Mara said. "The string `context-management-2025-06-27` names the context editing beta."

Tomas wanted to know how a second beta would fit. Mara typed `betas=["feature1", "feature2"]` with placeholder names and explained that each feature is its own entry in the list.

"My service is in Go," he said.

"Then the namespace is `client.Beta`, and the list is `Betas: []anthropic.AnthropicBeta{"feature1", "feature2"}`. C# also uses `client.Beta`, with `Betas = ["feature1", "feature2"]`."

She went through the remaining languages. Java starts at `client.beta()` and chains `.addBeta("feature1").addBeta("feature2")`. Rust starts at `client.beta()` too and writes `.betas(["feature1", "feature2"])`. PHP uses `$client->beta` with `betas: ['feature1', 'feature2']`. TypeScript and Ruby keep `client.beta` and write `betas: ["feature1", "feature2"]`.

Tomas asked whether he could try the combination from a terminal first. Mara pointed to the `--beta` flag of the Claude Platform CLI. "Commas belong there," she said. "Pass `--beta feature1,feature2` as one flag. Repeating it as `--beta feature1 --beta feature2` works as well."